**`inline-tools-2026-09-15` doesn't stand in for a tool's own header**

`inline-tools-2026-09-15` enables the act of defining a tool in a system message on the Claude Messages API, in beta. It does not cover the requirements of the tool being defined. Dated tool types keep their own beta headers, so a server tool that needs one when declared in `tools` needs it just the same inside a `tool_definition`. That header must then accompany every later request in the conversation, not only the request that introduced the tool.